**I'm building an iPhone app that embeds Zoom meetings. How does the Zoom plugin for Claude suggest I structure it?**

The Zoom plugin, a partner-built Claude plugin in Anthropic's knowledge-work-plugins repository, has an iOS architecture guide in its Meeting SDK skill. That guide divides an iOS Zoom Meeting SDK app into four layers. The first is the app layer, written in UIKit or SwiftUI. Next comes a meeting orchestration layer, made of a state machine plus delegate fan-out. Third is an SDK adapter layer, which holds wrappers around the MobileRTC services. The fourth is a backend signature/token service, which keeps security-critical logic on the server side.